**We discover tool calls through webhooks in Claude Managed Agents, and after a reconnect we ignore old events. Is either a problem with async tools enabled?**

Both are. Async tools, in the Managed Agents beta, let the agent carry on while tool calls are open, so the session can stay `running` and a webhook for a given call might never arrive. To find calls, hold an event stream open, or extend your polling so that it lists the events of `running` sessions too.

Reconnection needs the same care. The agent may have made calls during the time your client was disconnected. Skipping earlier events leaves those calls unanswered, so go through what you missed and answer each of them.